Kwame, a data engineer, blocks uploads that contain a certain marker string. A large upload with the marker near its end reached the server anyway.

His check is a request hook on Claude Code's self-hosted Agent Proxy, the executable named `request` that reads requests on standard input. The body follows an empty line and extends up to the limit in `SELF_HOSTED_AGENT_PROXY_HOOK_MAX_BODY_BYTES`. A chunked body comes as one chunk. A longer body is truncated for the hook only, and the proxy still forwards the whole body, so the marker lay past what Kwame's rule saw. Because his rule reads the body, he blocks truncated requests:

```sh
[ "$CLAUDE_AGENT_PROXY_BODY_TRUNCATED" = 0 ] || exit 2
```

Slow uploads behave differently. If the body arrives too slowly, the proxy answers 503 without running the hook.